**Fetching the next batch of thread events on Amazon Bedrock**

When a thread in Claude Managed Agents on Amazon Bedrock has more events than one response holds, the remainder is fetched with a cursor. Copy the opaque `next_page` value from the response you just received and send it with the following request to the beta List Session Thread Events endpoint. Movement through the results goes in the forward direction only. The optional string query parameter that carries the cursor is `page`.